A corporate development manager is modeling a purchase in which several numbers are uncertain and some of them tend to move together. Three hand-picked cases feel too thin, and he wants to know what he must supply to run thousands of them.

Monte Carlo simulation in the `creating-financial-models` skill, found in Anthropic's claude-cookbooks repository, models uncertainty in key inputs by running thousands of scenarios with probability distributions. The skill, a custom one for Claude, requires three things for it: probability distributions for the uncertain variables, correlation assumptions between variables, and a number of iterations, typically 1,000 to 10,000. The correlation assumptions are where the manager states which numbers move together.

An example request from the skill falls inside the typical range: "Run a Monte Carlo simulation on this acquisition model with 5,000 iterations".